**Tokens left out of the top-level `usage` fields**

The top-level `usage` fields of the Claude beta Messages API leave out the tokens of compaction, the server-side request that summarizes the context being closed. A developer who wants to see those tokens has to look at the per-iteration breakdown in `usage.iterations`. There, the usage of that summarizing operation is reported in its own item, the `compaction` entry.